**Checking and pruning channel memory in Claude Tag**

Channel memory is what Claude Tag has saved about a Slack channel, and Claude decides what goes into it. Asking shows what it kept:

```text
@Claude what do you remember about this channel?
```

To remove something stale, point to the exact entry:

```text
@Claude that's outdated — forget the entry about the old project name.
```

Naming the entry spares Claude from guessing what is out of date, which it has to do when told only "clean up your memory".